**Helm instructions as the fallback for Argo CD and `kubectl apply`**

The Helm instructions for renewing your own server certificate on a Claude Enterprise MCP tunnel also cover installs that weren't deployed with Helm commands. An install managed through Argo CD, or through `kubectl apply` (Kustomize counts here), follows them at any point where its tool has no instructions of its own. The step that writes `tls.crt` and `tls.key` to an install, for example, has only Helm and Docker Compose versions, so these installs take the Helm one.